Who should look for the **Tunnels** entry after Anthropic grants a Claude Enterprise organization access to MCP (Model Context Protocol) tunnels? A member whose role is either Primary Owner or Owner will see it in claude.ai's **Organization settings**. Tunnel instructions use the single word "Owner" for both roles, so a step such as "have an Owner revoke a setup token" can be carried out by a Primary Owner as well.